The figure 200 MB appears twice in Claude's plugin rules for chat and Cowork: it is the maximum size of a plugin and the largest file that **Upload plugin** takes. Two more caps apply on those surfaces, 5,000 files per plugin and 25 self-added marketplaces, with the marketplace count kept per account within each organization. These account limits don't extend to Claude Code, where each install is tied to a machine.